**My old MCP App widgets already turn grey when a newer one shows up. That's the whole job, right?**

Not yet. The supersession election only matters if superseded instances actually stop talking to Claude, because each live copy can independently send messages and model-context updates. Guard every call to `app.updateModelContext` or `app.sendMessage` from `@modelcontextprotocol/ext-apps` with the `superseded` flag that the election sets. The TypeScript cart example repeats the check in the click handler that triggers the call:

```ts
function updateModelContext() {
  if (superseded) return;
  app.updateModelContext({
    content: [{ type: "text", text: `Cart has ${items.length} item(s): ${items.join(", ")}.` }],
  });
}

addButton.onclick = () => {
  if (superseded) return;
  items.push(pickRandomItem());
  render();
  updateModelContext();
};
```

`addButton` is an element in your widget's DOM, `items` is the cart's list, and `pickRandomItem` and `render` are your own functions.